At a wedding venue, a developer built an approval list for refunds and then fed it the convenient way: whenever a tool result contains the word "approved", the loop adds that refund to the list. The agent runs on the Claude API with async tools, whose results can arrive long after their calls.

That shortcut defeats the check, since a client's email passed on by a tool could contain the same word. Records that gate a risky call must be filled by the approver or the checking system itself. Nothing that Claude sends and no text that a tool passes on should write to them. In Python:

```python
# Your approval system fills this store. Nothing in the conversation can write to it.
approved_refunds: set[str] = set()
```

The venue's approval system adds IDs to `approved_refunds`, and the function behind the `issue_refund` tool only checks whether an ID is there.